**Signing the MCP tunnel server cert by hand. My box has OpenSSL 1.1.1 and `-copy_extensions` isn't available. Workaround?**

`-copy_extensions` exists only in OpenSSL 3.0+. Use `-extfile`, which also works on 1.1.x. For a manual Helm deployment of MCP tunnels on Claude Platform (research preview), with your CA in `data/ca.crt` and `data/ca.key` and `TUNNEL_DOMAIN` exported as your tunnel's domain:

```bash
cat > data/tls.ext <<EOF
subjectAltName = DNS:${TUNNEL_DOMAIN},DNS:*.${TUNNEL_DOMAIN}
authorityKeyIdentifier = keyid,issuer
extendedKeyUsage = serverAuth
EOF

openssl req -newkey rsa:2048 -nodes \
  -keyout data/tls.key -out /tmp/server.csr \
  -subj "/CN=${TUNNEL_DOMAIN}"
openssl x509 -req -in /tmp/server.csr \
  -CA data/ca.crt -CAkey data/ca.key -CAcreateserial \
  -out data/tls.crt -days 90 \
  -extfile data/tls.ext
```

The result is `data/tls.crt`, a CA-signed server certificate valid for 90 days.